# Changelog: our in-house Python wrapper for Resumable Messages

The wrapper calls the Claude API with the Resumable Messages beta, where a resumption token lets a later request resume a turn.

**Fixed: stored requests lost their key order.** Our cache sorted JSON keys on save. A resuming request has to match what its token allows in fields, beta headers, user profile and blocks, and a change in key order can count as a difference. The result was the 400 code `resumption_request_changed`. We now preserve order. On this code, callers correct the request, check whether `max_tokens` is too low, and keep the same token.

**Fixed: a 529 was treated as fatal.** `resumption_token_check_unavailable` arrives with a 529, not a 400. The wrapper now resends the resuming request with the same token. A served retry is billed and can run server tools again.

**Fixed: truncated blocks.** We dropped deltas marked `replayed: true` entirely. They now always go into the block, and only the display skips them, when the output was already shown.

**Changed: message thread recovery.** Without a usable token, the wrapper sends the full conversation in a new create request, unless the request only adds a `user` message. If that request gets `thread_not_found`, the wrapper sends the full conversation in a new create request.

**Added: model allowlist.** It holds `claude-haiku-5-5`; `claude-sonnet-5`, `claude-sonnet-5-5` and `claude-sonnet-5-6`; `claude-opus-4-8`, `claude-opus-5`, `claude-opus-5-5` and `claude-opus-5-6`; `claude-mythos-5`, `claude-mythos-5-1` and `claude-mythos-5-2`; and `claude-fable-5`, `claude-fable-5-1` and `claude-fable-5-2`.